**If `api.anthropic.com` isn't in my environment's host list, can sandbox code still use a vaulted Claude API key?**

In a `limited` environment on Claude Managed Agents (beta), no: sandbox code can call the Claude API directly only if `allowed_hosts` lets it reach `api.anthropic.com`. You still should not give the agent a Claude API key or Claude API access token, even through a vault.

Once that host is reachable, code in the sandbox can do anything the credential allows, including starting sessions, deleting sessions, and using web search and web fetch. Those direct calls bypass the controls you configured, because the agent's tool settings, approvals, and budget do not apply to them.